**Q: Okay, I've run my `get_current_datetime` function and added the result to my message list. What does the last call to the Claude API look like in Python?**

It is another `client.messages.create` call:

```python
client.messages.create(
    model=model,
    max_tokens=1000,
    messages=messages,
    tools=[get_current_datetime_schema]
)
```

Two arguments deserve a check. `messages` has to hold the full history: the original user message, the assistant message with the tool use block, and the user message with your tool result block. `tools` has to repeat the tool schema, `get_current_datetime_schema`, because Claude relies on it to understand the tool references in that history. Claude then replies with a final message that works the tool result into a natural response for the user.